Devon's TypeScript tool for a hotel booking agent returns room prices as a JSON object and adds a text note saying that prices exclude breakfast. The note never gets to Claude. This follows from how the Claude Agent SDK handles `structuredContent`, the optional JSON object that a custom tool's result can carry beside its `content` array. When a TypeScript `tool()` handler succeeds and sets a non-empty `structuredContent` object, Claude receives that JSON in place of the result's text blocks. Image and resource blocks in the result are still delivered along with the JSON.

To get the note through, Devon moves it into the object:

```typescript
return {
  content: [{ type: "text", text: "Room prices" }],
  structuredContent: {
    room: "double",
    price: 140,
    note: "Prices exclude breakfast"
  }
};
```

A room photo added to `content` as an image block would reach Claude as well.